After an upgrade, Aoife, an IT administrator, finds that the gateway her organization uses for Claude apps will not start. The only unusual item in its configuration is a helper path that a colleague entered for one of the centrally managed MCP servers.

That path is worth checking first. Claude Code 2.1.281 changed the Claude apps gateway to refuse to start when a `managedMcpServers` entry has an `envHelper` path beginning with either of these prefixes:

```
\??\
/??/
```

The reason is compatibility with the client: current Claude Desktop refuses to run a path of that form. Aoife should look through each `managedMcpServers` entry, find any `envHelper` value that starts with `\??\` or `/??/`, and rewrite it so that it no longer begins with those prefixes.